A validator keeps rejecting the reply from Priya's recipe-planning server. Her Model Context Protocol (MCP) server answers a request for its available templates with nothing but an array, and she wants to know what else has to be there.

Under MCP specification 2026-07-28, the result of a `prompts/list` request is a `ListPromptsResult`, and the array is only one of four required fields:

```ts
interface ListPromptsResult {
  _meta?: ResultMetaObject;
  resultType: string;
  nextCursor?: string;
  ttlMs: number;
  cacheScope: "public" | "private";
  prompts: Prompt[];
  [key: string]: unknown;
}
```

Priya has to send the string `resultType`, the number `ttlMs` and a `cacheScope` of `"public"` or `"private"` alongside `prompts`, her array of `Prompt` objects. She may leave out `_meta` (a `ResultMetaObject`) and the string `nextCursor`. The index signature on the last line permits additional keys beyond the named ones.